**Q: I'm rebuilding a conversation history for the Claude Messages API and need to send a code execution result back. What does that block look like?**

On `POST /v1/messages`, it is a content block with `type: "code_execution_tool_result"` inside a user message. It carries a `tool_use_id` string, a `content` object and, optionally, `cache_control`. The `content` takes one of three forms, identified by its own `type`:

- `code_execution_result`, for output with plain `stdout`
- `encrypted_code_execution_result`, for output whose standard output is encrypted
- `code_execution_tool_result_error`, which holds an `error_code`

```json
{
  "type": "code_execution_tool_result",
  "tool_use_id": "<tool use id>",
  "content": {
    "type": "code_execution_result",
    "stdout": "42",
    "stderr": "",
    "return_code": 0,
    "content": []
  }
}
```

Code that builds or validates these blocks should handle all three content types.